**Q: Does "Skip all approvals" in Claude Desktop tasks apply to Claude in Chrome, or will it keep asking about websites?**

Skip all approvals is the permission mode in which Claude uses tools, edits files, and fetches web pages in a task without asking, which can put organizational data at risk. Claude Desktop v20.10192.0 (2026-12-29) extended it: in third-party (3P) deployments managed by the Enterprise Admin Console, it also covered Claude in Chrome in tasks.

Website prompts dropped under two conditions together. Where `autoModeEnabled` was `true` and the model supported Auto mode, Claude no longer asked about most websites. The change said most websites, so some could still bring a question.